Who opens the connection when Claude, called through the Messages API, uses a tool that lives on a remote MCP server? Anthropic does, on its own side, provided that the request uses the right feature. The developer sends the request with the SDK method `client.beta.messages.create(...)` and includes the required beta flag `mcp-client-2025-11-20`, and Claude can then call the server's tools directly. This server-side arrangement is the MCP connector, which is in beta.